A freight rail operator's sync tool reads each Slack channel's Claude settings, edits the standing guidance and writes everything back. One engineer worries about the signals channel, where Claude is set never to stop reading on its own: if that option isn't offered there, will the write fail?

It won't fail for that reason. In the Claude Tag API (beta; Claude Enterprise organizations only), sending the `always_awake` or `thread` reply mode to a channel where that mode isn't available returns `400`, unless the channel already stores that mode. The signals channel stores `always_awake`, so this part of the update passes the availability check:

```json
{"settings": {"reply_mode": {"type": "always_awake"}}}
```

The exception belongs to that channel alone. `always_awake` might not be available in another channel, and the same body sent to one that lacks it and doesn't already store it gets `400`.